A team lead at a consulting firm wanted the **Default** choice in Claude Code's `/model` picker to stay inside his project's list of allowed models. He set `"enforceAvailableModels": true` next to `availableModels` in `.claude/settings.json`. It worked on his personal computer and had no effect on company machines.

The difference is managed settings, the configuration an organization deploys. `enforceAvailableModels` is accepted in any settings file: user, project, local, or managed. Once an organization deploys any managed settings, however, Claude Code reads this key only from the managed source and ignores it in the other files.

He needs the firm's administrator to set `enforceAvailableModels` to `true` in the managed configuration. The key also depends on a non-empty `availableModels` list and on Claude Code v2.1.175 or later.